Batch reporting on Eulerian Technologies data from within Claude is represented by tools whose names end in `_batch_reporting`, including `kinds_batch_reporting`, `dimensions_batch_reporting`, `mcp_analytics_batch_reporting` and `flat_aggregate_batch_reporting`. Three more tool names sit next to them in the same list: `eulerian_tool_invoke`, `getallowedwebsite_account` and `mcp_analytics_autoreport`. All seven are listed on the Claude marketplace as tools of the Eulerian Marketing Platform MCP.